**Q: Our GC asked me how privilege is handled before we switch on the claude-for-legal managed agents. What should I tell her?**

According to the anthropics/claude-for-legal repository, everything these agents produce is attorney work product in a normal deployment. Every manifest includes a headless append, which is text added to the agent's system prompt, and it instructs the agent to prepend the work-product header from the user's plugin configuration. The repository gives deployers two instructions. Confirm the header with your legal team before deploying. If your deployment processes material that should not be retained, also review Anthropic's data retention settings and your own storage retention before turning the agents on.